**Can Claude give me character offsets for the phrase it relied on?**

*I feed my own documents to Claude as `search_result` blocks through the Messages API, and I'd like to underline the exact words behind each claim.*

Search result citations carry no character offsets. Claude cites whole text blocks from a result's `content` array and never a substring inside one, so the text block is the smallest thing a citation can point to. You control the granularity when you build the request: split each result into smaller blocks, and the citations become narrower.

```json
{
  "type": "search_result",
  "source": "kb://article-1234",
  "title": "Shipping Policy",
  "content": [
    { "type": "text", "text": "Orders ship within two business days." },
    { "type": "text", "text": "Express delivery is available on weekdays." }
  ],
  "citations": { "enabled": true }
}
```

With this layout, a citation can cover the first sentence alone. Had both sentences shared one block, every citation would return both.